MCP Servers, the Model Context Protocol (MCP) servers that wrap outside services and supply tools for Claude applications, can be created by anyone. Service providers themselves often build official MCP implementations. As an illustration of how that could look, AWS might release its own official MCP Server with tools for its various services. Authorship is not restricted to the company behind a service.